A "reason", in the vocabulary of claude.ai's Security posture page, is a comment on an accepted risk for an automatic control or an information-only control. Reasons follow the same visibility rule as the page's other comments. Whatever the page displays to an Owner is also displayed to a member with the custom role setting **Can view** or **Can manage**, so granting either one includes access to the reasons.